`expires_at` was the field through which the Admin API exposed a Claude API key's expiration after key expiration launched on July 8, 2026. It was reported for each key in List API Keys, the Admin API operation that lists keys. An email notice complemented the field: Anthropic wrote to the person who created a key before it expired, provided the key's lifetime was 7 days or longer.